**Q: Someone on my team says the AI at SK Telecom now does after-call work better than the human agents do. Is that true?**

No, the reported figure puts it below human agents. According to Anthropic's case study on SK Telecom (SKT), response quality in Claude-powered post-call processing was approximately 89% of that of human agents. Post-call processing is the routine work done after a customer call: summarization, topic classification, to-do list generation, and sentiment analysis. SKT's Post-Call Processing solution automates these tasks while maintaining human oversight of the results. The 89% figure is approximate and is measured relative to human agents' quality, which serves as the benchmark.